**I need exact Opus and Sonnet model IDs for a config allowlist. Which ones work with the SDK tool runner?**

The tool runner, the beta helper in Anthropic's SDKs that runs tools when Claude calls them, supports seven Opus models and four Sonnet models.

Opus:
- `claude-opus-5-6`
- `claude-opus-5-5`
- `claude-opus-5`
- `claude-opus-4-8`
- `claude-opus-4-7`
- `claude-opus-4-6`
- `claude-opus-4-5-20251101`

Sonnet:
- `claude-sonnet-5-6`
- `claude-sonnet-5-5`
- `claude-sonnet-5`
- `claude-sonnet-4-6`

Copy `claude-opus-4-5-20251101` with its date suffix, since it's the only dated ID among these eleven. The ID goes in the runner's `model` parameter, for example `model="claude-opus-5-6"` in the Python SDK's `client.beta.messages.tool_runner(...)`. Fable, Mythos and Haiku models are supported as well.